Omar keeps a separate working copy of his repository in a sibling folder. Whenever he asks Claude Code to move into it, an approval prompt appears. He has chosen "don't ask again" and added a permission rule, yet the prompt keeps returning.

This behavior is expected. Claude moves between git worktrees (separate working directories with their own files and branch) using the `EnterWorktree` tool. When the target path lies outside the repository's `.claude/worktrees/` directory, Claude Code asks for approval first. Such a move carries a lot with it: the session's working directory, its write access, and project configuration such as `CLAUDE.md` and settings all shift to that location.

Neither an `EnterWorktree` permission rule nor "don't ask again" suppresses the prompt. Only `bypassPermissions` mode skips it, so in any other mode Omar approves the move to his sibling folder.